**Relative-path plugins in a local marketplace (Claude Code)**

A relative-path plugin, listed in a marketplace that you added from a local path, loads in place from its path inside the marketplace folder. Claude Code picks up your edits to that source directory at the next session start or when you run `/reload-plugins`, and no version bump is needed. The plugin's hook processes, MCP servers and LSP servers receive a `CLAUDE_PLUGIN_ROOT` that points at the source directory.